The Legal Builder Hub `uninstall` skill treats the 12 core plugins that ship with Anthropic's claude-for-legal repository as off-limits. Its instruction to Claude reads: "Never uninstall a first-party plugin's skill." The test is based on location. If the skill that the user named resolves to a path inside one of those 12 plugins, Claude is to refuse the request.